The owner of three bakeries sees that this quarter's sales differ from last quarter's and asks her bookkeeper to show, step by step, how one number turned into the other.

The tool for this is a waterfall chart, also called a bridge chart. The variance-analysis skill in Anthropic's finance plugin describes it as a way to visualize variance decomposition, the splitting of a total change into its causes. It shows how one value becomes another through a series of positive and negative contributors. Its data has three parts and a check:

```
Starting value:  [Base/Budget/Prior period amount]
Drivers:         [List of contributing factors with signed amounts]
Ending value:    [Actual/Current period amount]

Verification:    Starting value + Sum of all drivers = Ending value
```

For the bakeries, last quarter's sales are the start, this quarter's are the end, and each cause carries a plus or minus amount. The bookkeeper confirms the chart by adding the drivers to the start and matching the ending value.